**`traces/` as the analyzer's input**

`traces/` is what the analyzer reads between rounds of `/claude-api hillclimb`, the analyzer being the step that studies transcripts of a Claude-powered app and proposes the next change. It is handed only the train cases' traces. Each round has its own `traces/` directory with one file per repetition, which allows a direct comparison of the same case and rep across variants:

```
baseline/traces/case_17_rep0.json
v2/traces/case_17_rep0.json
```

The diff shows exactly what behavior changed.